Copy recipients in the Compliance API Activity Feed follow three rules, one for each group of activities that the feed duplicates for linked organizations. A sign-in or sign-out is copied to the member's organizations. A failed sign-in is copied to the organizations of the member with that email address. A security setting change is copied to every organization the setting applies to, except that an organization whose settings page was used for the change has the original activity.